**Q: If the QuickBooks MCP connector starts exposing vendor payments one day, I gather the tax-season-organizer skill wouldn't need rewriting. True? And does the CSV route give different treatment meanwhile?**

True. The skill in Anthropic's small-business plugin tries the live connector first, so if the QuickBooks MCP later exposes vendor payment records directly, that first step succeeds and the CSV fallback is skipped. Its guide says no skill change is needed.

When a Transaction List by Vendor CSV is uploaded instead, Claude maps its columns to payee name, amount, date, payment method and EIN/SSN status. After that mapping, the aggregation and threshold logic is identical whether the data arrived through the connector or the uploaded file.